A volunteer editor of a community newsletter receives a JPEG illustration from a contributor and would like to know whether it passed through Claude. Squinting at the image for telltale signs gets her nowhere. The tool for this is the Claude Content Checker, which is free and checks whether a file contains a Claude-issued Content Credential. A Content Credential is signed provenance metadata, following the C2PA open standard, that Claude attaches when it generates a supported file type such as a PNG or JPEG. A found credential indicates that the file may have been generated or processed by Claude. An empty result is not proof of the opposite, since format conversion, re-saving, or screenshots can strip a file's metadata.